`Timeout` and `StreamIdleTimeout` are separate settings in the Anthropic C# SDK, and they measure different things. The first is the request timeout for a Claude API call. The second applies only to a stream that has already started, and limits how long it may deliver no data before it fails. `StreamIdleTimeout` is 5 minutes by default, and the value `Timeout.InfiniteTimeSpan` means no limit. This client sets both:

```csharp
using System;
using System.Threading;
using Anthropic;

AnthropicClient client = new()
{
    Timeout = TimeSpan.FromSeconds(42),
    StreamIdleTimeout = Timeout.InfiniteTimeSpan,
};
```